Searching Microsoft Entra app registrations for an Azure resource's managed identity turns up nothing, because such an identity has a service principal only. The GUID you need for an Anthropic federation rule, which governs access to the Claude API, is in the Azure portal: on the resource's **Identity** page, or on the **Overview** page of a user-assigned identity. Both system-assigned and user-assigned identities work. The same GUID fills `oid` and `sub` in the Entra token, and the portal labels it **Object (principal) ID**.